**Measuring plugin, connector and skill use on a given day**

How much each plugin was installed and invoked on a given day is reported, with pagination, by `GET /v1/organizations/analytics/plugins`, the Claude API's Get Plugin Usage operation. Daily usage for each connector comes from `GET /v1/organizations/analytics/connectors`, and daily usage for each skill comes from `GET /v1/organizations/analytics/skills`. Those last two beta Organization endpoints paginate with a cursor and are named Get Connector Usage and Get Skill Usage.